# How to seed an archive when records must outlast 6 years in the Compliance API

The Claude Compliance API keeps Activity Feed records for 6 years, and local session transcripts (sessions on users' machines) for 6 years by default. These steps apply when an organization's legal-hold or audit horizon for that data is longer.

**1. Confirm that an archive is warranted.** Direct API retrieval with no parallel copy is the default. Exporting is for data that must outlive retention or deletion: a horizon above 6 years, a content policy shorter than the eDiscovery horizon, a finite custom period that local transcripts must outlast, retention after deletion, Claude Tag transcripts that must be kept, or a possible hard-delete.

**2. Backfill the feed.** Persist `last_id` from a response and send it as `after_id`. This travels in the opposite direction from incremental reads.

```bash
# SAVED_LAST_ID holds last_id from a previous response
curl --fail-with-body -sS -G \
  "https://api.anthropic.com/v1/compliance/activities" \
  -H "x-api-key: $ANTHROPIC_COMPLIANCE_ACCESS_KEY" \
  -H "anthropic-version: 2026-10-21" \
  --data-urlencode "limit=5000" \
  --data-urlencode "after_id=$SAVED_LAST_ID"
```

**3. Keep up with new activity.** Pass a saved `first_id` as `before_id` to fetch activities newer than the cursor.

**4. Archive during ingestion.** Write each Activity Feed page and each local session transcript to your own storage as it arrives.

**5. Check the real deadline for local transcripts.** Six years is Anthropic's default, and two conditions change it. Organizations with HIPAA readiness enabled get 30 days. An organization that sets a finite custom conversation retention period takes control of the horizon, and that period applies even below 6 years. Export any transcript needed past the period before it expires, since lengthening the period afterward restores nothing.